A mobile-game studio drafts replies to app-store reviews in bulk every night. The job report says zero errors, yet a handful of reviews have blank or cut-off replies waiting in the publishing queue.

The job only filters out errored results. In a Claude API batch, a refused request is not one of those: it has `result.type: "succeeded"`. The refusal shows one level down, in the result's message, which has `stop_reason: "refusal"` and the same `stop_details` object that a request outside a batch would get.

The studio's importer needs a second test. After confirming that `result.type` is `succeeded`, it should read the message's `stop_reason`, and route any `refusal` to a review list without publishing its `content`, which is empty or incomplete. The existing code that reads `category` and displays `explanation` for live requests can be reused, since the object is the same.